`endpoint.url_validation` is the Zoom Team Chat webhook event that checks whether the developer controls the Bot Endpoint URL. Its payload contains a `plainToken`. The server must reply with JSON holding that same `plainToken` and an `encryptedToken`, the HMAC-SHA256 hex digest of `plainToken` made with the secret token. The Zoom plugin's implementation returns HTTP 200:

```javascript
function handleUrlValidation(req, res) {
  const { plainToken } = req.body.payload;

  const encryptedToken = crypto
    .createHmac('sha256', process.env.ZOOM_VERIFICATION_TOKEN)
    .update(plainToken)
    .digest('hex');

  return res.status(200).json({
    plainToken,
    encryptedToken
  });
}
```